**Q: Once a company turns profitable, how much of its past losses does Anthropic's 3-statement-model skill let it use against income? And what happens to tax in a loss year?**

The skill's formula reference, in the model-builder plugin of anthropics/financial-services, caps use of the net operating loss (NOL) when pre-tax income (EBT) is positive. NOL Utilized is the smaller of the beginning NOL balance and EBT × 80%, which the reference labels the post-2017 federal limit.

```
If EBT > 0:
  NOL Available = Beginning NOL Balance
  Utilization Limit = EBT × 80%  (post-2017 federal limit)
  NOL Utilized = MIN(NOL Available, Utilization Limit)
  Taxable Income = EBT - NOL Utilized

Taxes Payable = MAX(0, Taxable Income × Tax Rate)
```

When EBT ≤ 0, NOL utilized and taxable income are both 0. The MAX exists because taxes cannot be negative; losses create an NOL asset instead.